Creating an invoice, recording a payment or amending a contract can be done directly through Claude when the ERP behind it is Rillet. One condition applies to all three: they stay inside the permissions and controls that already exist. The Claude Marketplace listing for Rillet, an agentic ERP powered by Claude, labels this capability "Let Claude take action."